An engineering manager at a small studio is choosing tools for his team of Swift programmers. Before recommending a plugin for Claude, he asks two things: where it sits in the marketplace, and whether anyone has confirmed who made it.

The Claude marketplace listing for Swift LSP answers both. The plugin, which gives Claude real-time Swift code intelligence via SourceKit-LSP, appears under two categories, Engineering and Code. Its developer tier is Verified. That label has a specific meaning: Verified plugins come from developers whose identity Anthropic has verified. So the manager can tell his team that Anthropic has verified the identity of the developer behind Swift LSP, and that the plugin is filed under Engineering and Code.